**Can I give a developer the Workspace Billing role?**

*One of our developers on Claude Platform should hold Workspace Billing in a single workspace. How do I assign it, and what other roles are on offer?*

You can't assign it. Workspace Billing is never granted manually; a member inherits it by holding the organization `billing` role.

For organization users and developers, four workspace roles are assignable:

- Workspace Admin
- Workspace Developer
- Workspace Limited Developer
- Workspace User

If this person truly needs Workspace Billing, the route is changing their organization role to `billing`. That promotion gives automatic access to all workspaces, so it can't be confined to the single workspace you had in mind.